The write-spec skill in Anthropic's product-management plugin tells Claude to be opinionated about scope when drafting a feature spec. Its reasoning is that a tight, well-defined spec is better than an expansive vague one. For cases where the user's idea is too big for one spec, the skill directs Claude to suggest breaking the idea into phases and to spec the first phase.